A weather modeling assistant declares a 600-second maximum pause, yet Claude asks for 120 seconds. Which number applies, and does reaching it abandon the forecast job?

With async tools on the Claude API, the application holds Claude's `wait` call (leaves it unanswered) up to a time limit. The limit is the smaller of `timeout_seconds`, from Claude's call, and `max_wait_seconds`, from the wait tool's entry in `tools`. Here it's 120. In plain Python:

```python
limits = [s for s in (timeout_seconds, max_wait_seconds) if s is not None]
limit = min(limits) if limits else None
```

If neither is set, no limit exists, so consider one of your own. A wait that outlasts the prompt cache's lifetime loses the cache.

Reaching the limit ends only that one wait, and Claude can call `wait` again. To give up on a job that never finishes, the application has to end the async call itself.